Overnight, a scheduling agent at a dental-office software company stopped mid-task. The support engineer on shift needs to decide quickly whether a call to Claude failed or something broke in the code that drives the loop.

The agent uses the Messages tool runner in the Anthropic SDK, which repeats requests and tool uses, and OpenTelemetry tracing is on. The answer is in the string attribute `error.type` on the `anthropic.messages.tool_runner` span. If the loop failed, it holds the error type of the request that ended the loop. When the runner itself failed, the value is `client_error`.

If she sees a request's error type, she opens the `anthropic.messages.create` children to find that request. An error raised by a tool's code is a different case: it marks that tool's span `ERROR`, and the loop continues.